Ravi added event support to his build-monitoring MCP server and declared it in the `initialize` handshake. He connects with the MCP Inspector's default settings, finds no tab for it, and sees no related requests reach his server.

The protocol era explains it. The Inspector defaults to `legacy`, the protocol from before the 2026-07-28 revision, and the Events extension (`io.modelcontextprotocol/events`) exists only on the modern era. On a legacy connection the Inspector sends no `events/*` request and shows no **Events** tab, even when the server declares the extension in `initialize`. To get the tab, Ravi needs a modern connection to a server that advertises the extension. He can set Protocol Era to `auto` or `modern` in **Server Settings**. The `modern` value pins `2026-07-28` with no fallback, so a non-modern server fails loudly.